A finance analyst at a retailer keeps asking the IT owner for screenshots of how much staff use Claude Desktop in the company's third-party (Desktop 3P) deployment. The owner would rather let her look herself without making her a full administrator.

The figures live on the **Desktop usage** page. There are two ways in: **Organization settings > Desktop 3P > Desktop usage**, or **Analytics** in the user menu on claude.ai. Members with the Primary Owner, Owner, or Admin role can open it. So can any member whose role from the **Admin roles** page includes the **Analytics** permission, which fits the analyst's case: with such a role she can open the page directly. Data appears there only after an Owner or Primary Owner has turned on the **Report desktop usage to this organization** switch.